`base64`, `url` and `file` are the source types for an `image` content block in Claude's Messages API, and each takes different fields. The first needs `media_type` and `data` and embeds the encoded image in the request body. The second needs `url`, the address of an image hosted online. The third needs `file_id`, the identifier that a Files API upload returns. Neither `url` nor `file` works on Amazon Bedrock or Claude Models on Google Cloud (Google managed). As Python dictionaries:

```python
{"type": "base64", "media_type": "image/png", "data": image_data}
{"type": "url", "url": image_url}
{"type": "file", "file_id": file_id}
```